Transactions that are still pending may shrink a TRES Finance reconciliation gap after they confirm. To flag such cases, a gap row whose `pendingTransactionsCount` is above zero receives an amber warning badge. The rule is one of the edge cases handled by tres-recon-gaps, the gap-resolution skill in the TRES Finance plugin for Claude Code.